A finance director at a small logistics company looks at the monthly hosting bill and wonders whether the company would pay less on Amazon's cloud. She does not want to pay for an assessment that might only tell her to stay put.

Migration to AWS (`migration-to-aws`), a plugin listed in the Claude plugin marketplace on claude.com, is described in its listing as a no-cost tool for this question. It assesses three things about the current cloud provider: usage, geography and billing data. From those it estimates and compares Amazon Web Services (AWS) services and pricing. It then gives a recommendation, which can go either way: migrate to AWS, or continue using the current provider. The listing says it supports Google Cloud Platform and Heroku migrations, and notes that its AWS prices come from current published pricing that may vary over time.